**Q: I've always treated `max_uses` on Claude's web fetch tool as a hard ceiling per turn. Does that still hold now that we're trying Resumable Messages?**

It does not hold in that case. The `max_uses` parameter on the `web_fetch` tool in the Messages API limits the number of fetches in a turn. With Resumable Messages, a feature that is in beta, a turn that you resume with a resumption token can exceed `max_uses`. If you set that limit to reduce data exfiltration risk, account for resumed turns going past it. Other controls remain worth considering, such as `allowed_domains`, which restricts fetching to known safe domains.